Sales reps at Hannah's company send her customer agreements late on Friday, and she reads each one beside the company's standard terms, marking every clause that strays. Payment schedules and renewal wording are the usual culprits.

The Agent SDK workshop (anthropics/agent-sdk-workshop) lists an agent idea for this job under the name Deal desk. Its task is to review contract terms against standard policy and flag deviations, the same comparison Hannah does with a highlighter.

To build it in the workshop, a developer uses the `knowledge` and `support` tool categories and two sub-agents, `verifier` and `classifier`. Deal desk is among the ideas that the existing tool library already covers, which means no custom tool has to be written before trying it.